SEP-986, the Final proposal on Model Context Protocol (MCP) tool names created on 2025-07-16, states that tool names are case-sensitive. Letter case is therefore part of the name: `getUser` and `getuser` are different names under this format. The proposal permits both uppercase and lowercase ASCII letters, so either may appear in a name. SEP-986 is preserved as a record of the accepted design, and the current MCP specification gives the authoritative requirements.